**Q: We have about eight engineers who'll use Claude Code cloud sessions on our own servers. Can I run one big self-hosted runner with `--capacity 8` and call it done?**

No, not if those engineers work at the same time. In Claude Code self-hosted environments (public beta on Team and Enterprise plans), a runner locks to one owner at a time. The `--capacity` flag controls how many of that one owner's sessions run in parallel. It doesn't let different owners share a runner.

Your minimum replica count is therefore the number of users and Claude Tag agents you expect to be active concurrently. If all eight engineers are active together, you need at least eight runners, plus one for each Claude Tag agent active alongside them.